**My server has its own `--cli` argument. Will the MCP Inspector swallow it?**

*Unlucky naming: `server.js` accepts `--cli`, and so does the Inspector. Do I have to rename mine?*

You can keep it. The `mcp-inspector` launcher looks for mode flags only at the start of the command line. As soon as it reaches a token other than `--web`, `--cli` or `--tui`, it stops parsing and forwards the rest to the client untouched.

```bash
mcp-inspector --cli node server.js --cli
```

In this command, the first `--cli` selects the MCP Inspector's CLI client, and the last `--cli` is delivered to `server.js`. The same rule means that a mode flag meant for the Inspector has to come first, ahead of the server command.